**Who makes sure new keys are published early?**

With a managed identity provider, advance publication of signing keys usually happens without any action from you. Responsibility shifts once you operate the issuer, say an Okta custom authorization server on a rotation schedule you configured, a SPIRE OIDC discovery provider, or a Kubernetes cluster you manage. Early publication matters because Anthropic caches fetched key sets in the `discovery` and `explicit_url` modes of Workload Identity Federation on Claude Platform. The thing to verify is the issuer's key rotation policy.